Yesterday Felix, a grant writer, spent an hour refining a proposal with Claude in Google Docs on his office computer. At home on his laptop the conversation is gone, and he asks his co-author whether she can see it.

She can't. Claude for Google Workspace (beta; Pro, Max, Ultra, Team, and Enterprise plans) saves chat history in the browser, per file. A conversation won't be there in a different browser, in a private window, after clearing site data, or in a copy made with File, Make a copy. It does not sync across devices, so Felix finds it by reopening Claude in that file in his office browser. Collaborators never see his chat, but they do see Claude's edits in the file and in version history, attributed to him.